An energy-monitoring startup has Claude (`claude-opus-4-7`) call a remote tool that plots usage. No plot ever arrives, only a note that an image was left out, whatever the size or format.

The calls go through the MCP connector, the beta Messages API feature for remote Model Context Protocol (MCP) servers. It drops tool images every time in four situations:

- The request lacks the `mcp-client-2026-11-21` beta header.
- The tool reports an error.
- The model is Claude Mythos Preview, or a Claude 4.7 or earlier model.
- The request runs on a Microsoft Foundry deployment hosted on Azure.

The model explains this startup's symptom, since `claude-opus-4-7` falls under the third case. Switching to a model such as `claude-opus-5-6` removes that cause. The developer should then confirm the header, the `is_error` value in the `mcp_tool_result` block and the hosting platform.